**Pinned agent versions in deployments and `predefined_agents`**

A deployment in Claude Managed Agents (beta) pins an agent version, so after an agent update each deployment must be pointed at the new version. `predefined_agents` pins in the same way. This list appears under an agent's `subagents` or `workflows` and names other agents. An agent that lists the updated agent there keeps the version it pinned, so that listing agent needs an update too. The field is spelled `predefinedAgents` in Java and PHP and `PredefinedAgents` in C# and Go.